Sending the announcement stays in the user's hands: the text is stored in Slack as a draft rather than posted to the channel, and the user reviews and sends it from the Slack client. Claude's last instruction is to tell the user that the draft is ready there. That is how the Slack plugin's `draft-announcement` command, in the anthropics/knowledge-work-plugins repository, ends.